A community theatre's lighting desk takes cues from Claude, and the stage manager wants each reply to change only one thing so that she can watch every step. The developer's Managed Agents prototype offers no switch for this.

Several tool calls in a single response is called parallel tool use. Managed Agents (where it is in beta) keeps it always on. Only the Messages API can turn it off. There it is on by default, and `disable_parallel_tool_use` set to true disables it. The flag belongs inside the `tool_choice` object and is not a top-level request parameter. In the Python SDK:

```python
response = client.messages.create(
    model="claude-opus-5-6",
    max_tokens=1024,
    tools=tools,  # the lighting desk's tool definitions
    tool_choice={"type": "auto", "disable_parallel_tool_use": True},
    messages=[{"role": "user", "content": "Set up the opening scene."}],
)
```

With type `auto`, `claude-opus-5-6` calls at most one tool per response and can still answer in plain text. The lighting desk therefore belongs on the Messages API.